A newly independent advisor has connected his CRM and portfolio system but no research provider. He asks for a prep and mentions that the client wants to talk about bond markets.

The `/pre-meeting` skill of Claude for Financial Advisors, Anthropic's plugin, leaves an unconnected research platform out of the document entirely. It appears on no Sources line in the Data Note, gets no "— pending" or gap line, and prompts no action item to find research. Nothing is pasted or uploaded in its place. His bond topic still goes in, as a talking point written from the household's own sources and his question. Because he named a topic, Claude is told to say once, in chat, that this is where a research platform such as Capital Group's would be read and none is connected. If he has already said he doesn't have one, Claude doesn't raise it.